A security engineer is asked to set up the retrieval of session transcripts for his Enterprise organization's legal team. Before filing a request, he wants to know whether he needs a new credential and which permission it must carry.

No new key is called for. Anthropic's claude.com changelog tells organizations to use their existing Compliance Access Key with the Compliance API session endpoints, together with this scope (the permission attached to access):

```
read:compliance_user_data
```

The same key and scope apply to the transcripts those endpoints return: Cowork and Claude Code sessions, which are generally available, and Claude Science and Claude for Microsoft 365 sessions in Excel, PowerPoint, Word, and Outlook, which the local session endpoints return in beta for Enterprise organizations. He uses the Compliance Access Key his organization already has, with `read:compliance_user_data`.